The plain model ID `claude-opus-4-6` names Claude Opus 4.6 on these five platforms:

- Claude API
- Claude Platform on AWS
- Microsoft Foundry
- Claude Models on Google Cloud (Google managed)
- Claude Models on Google Cloud (Anthropic managed)

The model is offered on six platforms in total. Amazon Bedrock (`bedrock-runtime`) is the one exception and identifies it as `global.anthropic.claude-opus-4-6-v1`.